**Routing Claude Code through a proxy, and the effect on Remote Control**

Remote Control in Claude Code is unavailable when the API endpoint has been redirected to any host besides `api.anthropic.com`. This matches how the feature behaves on Microsoft Foundry, Amazon Bedrock, and Google Cloud's Agent Platform, where it is also disabled. Such a redirect is what you configure when API requests need to pass through a proxy or gateway, and the environment variable that performs it is `ANTHROPIC_BASE_URL`.